**What is `CMA_SANDBOX_CPUS` for, and do I need to set it?**

It's a setting in the `.env` file of the self-hosted Claude Managed Agents Docker Compose stack, and it applies to small machines. The stack calls for a host with at least two CPUs, on either x86-64 or Arm. When the host has fewer than two, set `CMA_SANDBOX_CPUS` to the number of CPUs the host has, and do so when you create `.env`. For a one-CPU machine, the line is:

```text
CMA_SANDBOX_CPUS=1
```

A host with two or more CPUs already meets the requirement, and the standard five-variable `.env` doesn't include this setting. The file lives beside `docker-compose.yml` in the release's `compose` directory.